When data on Claude Platform is copied into a backup or snapshot, the copy inherits the customer's encryption key. That inheritance is part of customer-managed encryption keys (CMEK), the feature that encrypts stored data with a key the organization manages. Developers who use batches or skills get coverage too, since CMEK applies the customer's key to what the Batch API and Skills API keep at rest.